A client has asked Marcus, an associate advisor, to email over the portfolio pages after Thursday's review, and he wonders whether he can paste them straight from his meeting prep.

His prep came from `/pre-meeting`, the skill in Anthropic's Claude for Financial Advisors plugin that assembles a review document for the advisor. Its instructions say that if the document or any excerpt will be shared with the client, Claude should recommend running those excerpts through `/compliance` first. For Marcus, that means the portfolio pages go through `/compliance` before he emails them. The recommendation is triggered by sharing, whether of the whole document or a single passage.

The skill also limits what goes into the file at all. Because the document carries client data, it is to hold what this meeting needs and nothing more.